**What comes back after saying yes**

Kofi is a backend developer adding a row to his company's approvals dashboard each time someone is granted more Claude spending room. He needs to know which columns he can fill from the response.

The Claude API's beta Approve Spend Limit Increase Request endpoint (`POST /v1/organizations/spend_limit_increase_requests/{spend_limit_increase_request_id}/approve`) returns an object whose `type` is `spend_limit_increase_request`. It includes `id`, `actor` (who submitted the request), `created_at` and `period`. It describes the outcome with `resolution`, `resolved_at` and `resolved_by`. It also carries `spend_limit`, the configured cap, and `spend_summary`, a row from the per-member effective-limit report. The `status` field takes one of three values: `"approved"`, `"denied"` or `"pending"`. Kofi maps `actor` to his requester column and `status` to his state column.